**Q: I assumed the Statsig connector for Claude only had tools for gates, experiments and dynamic configs. Is that the whole list?**

That is only half of it. The Statsig connector for Claude lists 18 tools in total. Nine are the create, read and update tools for gates, experiments and dynamic configs, such as `gate_read` and `experiment_update`. The other nine are `api_read`, `api_write`, `api_destructive`, `discover_tools`, `fetch`, `search`, `get_context`, `log_read` and `metric_read`. A given user may not have every listed tool, since availability depends on that user's access and the Statsig project's configuration, and sensitive operations require confirmation.